When several AI agents split a task among themselves, their work has to be coordinated, and different use cases raise different coordination challenges. Anthropic sorts the answers into two fundamental concepts in the "Common architecture patterns" chapter of its guide "Building Effective AI Agents": the centralized architecture and the decentralized architecture. Multi-agent systems, the guide states, organize around these two ideas.